**What does clarity-cro-prioritization actually produce?**

It produces a backlog of conversion optimization work, ranked by evidence. The clarity-cro-prioritization skill belongs to Microsoft Clarity Skills - Automations.app, a plugin in the Claude marketplace made by Automations.app, and the "cro" in its name refers to conversion optimization. Its input is aggregate behavioral clues from Microsoft Clarity, and the listing says it turns those clues into "an evidence-ranked conversion optimization backlog." The order of items in that backlog therefore follows the evidence for each one.